A request from Claude Code can be turned away because it carries a field that the receiving endpoint does not accept as input. The endpoint answers with status 400 and says which field caused the rejection, for instance the beta-only `context_management`. Claude Code shows this as `API Error: 400 ... Extra inputs are not permitted`, with the field name placed in front of that phrase, as in `context_management: Extra inputs are not permitted`. Start troubleshooting by reading that name.